Between your own commerce systems and an Anthropic-hosted shopping agent, the `anthropics/commerce-agents` design places two layers. Nearest to your systems is `StorefrontBackend`, the backend over which the storefront tools are served. In front of it is a Python MCP server, which receives the hosted agent's calls using the streamable HTTP transport. That server is `storefront_mcp_server.py`, in the repository's storefront-mcp-server directory under `shopping-agent/managed-agents/`.